**Anthropic-run Claude Managed Agents: how long are session transcripts kept, and does Legacy ZDR apply?**

When Anthropic runs Claude Managed Agents, it stores each session's transcript until you delete it. A legacy zero data retention (Legacy ZDR) arrangement doesn't cover these transcripts.

The same holds for self-hosted sandboxes, a setup in which you host only the sandboxes and Anthropic runs everything else: Anthropic still stores the transcripts until you delete them, outside Legacy ZDR. Don't confuse that setup with self-hosted Claude Managed Agents, where you run the server, its database, and the sandboxes. There, you store each transcript yourself, and model calls carry the conversation to your inference provider.